**Q: Someone told me Claude Agent SDK failed only one run on Freedom Forever's web automation benchmark. Is that right?**

Yes. On the internal benchmark that solar installer Freedom Forever built for automating permit submissions on third-party websites, Claude Agent SDK passed 39 of 40 runs, a score of 97.5%. Rob Richardson, the company's VP of Product, explained the miss in Anthropic's case study: "The single failure was a rate limit issue from running dozens of parallel agents, not the agent itself." Richardson also said that other frameworks hit 20–60% at higher cost. These figures come from Freedom Forever's own test, which ran five iterations on each of eight internal mock sites.